**Code review question: the TypeScript refresh sample sets `onHold` before anything has failed. Is that a bug?**

It's deliberate. Anthropic's full Linked billing refresh sample (Claude Platform OAuth, beta) marks the stored tokens as on hold before the refresh token leaves the process, so that a crash can't lead to a second send. This matters because a replaced token that reaches `auth.claude.com` after 30 seconds ends the connection. The field is `onHold` in TypeScript, Java and PHP, `OnHold` in C# and Go, and `on_hold` in Python.

Two related safeguards work with it. The sample holds a lock for each customer from reading the stored tokens until the new ones are stored. If only the write to your secret store fails, it repeats the write and not the refresh.